**`disableWindowsBashCommandSplit` in Claude Code on Windows**

`disableWindowsBashCommandSplit` turns off the command split in Claude Code on Windows. It was named in the notes for version 2.1.336 (December 3, 2026), which widened the reach of three Bash fixes from version 2.1.335: the long-command, path-hint and working-folder fixes. With 2.1.336, those Windows fixes also applied on Team, Enterprise and API keys.